**A teammate wants to delete the `try` around our `json.loads` on Claude's streamed tool input, calling it defensive clutter. Who's right?**

You are, if any tool sets `eager_input_streaming` to `true`. That setting turns on fine-grained tool streaming in the Claude Messages API, where the server sends fragments without validating them, so valid JSON is not guaranteed. In Python, with `tool_inputs` mapping each block's `event.index` to its joined `partial_json` string, the handler for `content_block_stop` should read:

```python
raw_input = tool_inputs[event.index]
try:
    parsed = json.loads(raw_input)
except json.JSONDecodeError:
    print(f"Invalid tool input: {raw_input}")
else:
    print(f"Tool input: {parsed}")
```

The `except` branch still has the raw string to work with, and the `else` branch is the only place where `parsed` gets used. A response that ends at `max_tokens` can cut a parameter short as well, which this same guard catches.